A truncation note at the end of advice tells the executor model that its advisor ran into an output limit. This happens in the Claude API advisor tool (beta), where the executor generates most tokens and the advisor model handles planning. Alongside the note, the advisor's result block reports `stop_reason: "max_tokens"`. The limit covers the advisor's thinking and text combined, applies to each call separately, and is set by the tool definition's optional `max_tokens` field:

```json
{"type": "advisor_20260301", "name": "advisor", "model": "claude-opus-5", "max_tokens": 1000}
```